**Code review: Python port of an `ant` CLI request to the Claude API**

The original script ran `ant beta:messages create --beta interleaved-thinking-2025-05-14` and piped in a YAML heredoc holding `model`, `max_tokens`, `thinking` (`type: enabled` plus `budget_tokens`), `tools` and `messages`. The proposed Anthropic Python SDK version follows, where `tools` and `messages` hold the same tool definitions and conversation:

```python
response = client.messages.create(
    model="claude-sonnet-4-6",
    max_tokens=16000,
    thinking={"type": "enabled", "budget_tokens": 10000},
    tools=tools,
    messages=messages,
)
```

**Comment 1: the beta header was lost.** The CLI flag turned on interleaved thinking, which lets Claude Sonnet 4.6 think between tool calls. This request uses manual extended thinking, the legacy budget-based mode, and that mode interleaves only when the header is present. Move to the beta namespace and add `betas`:

```python
response = client.beta.messages.create(
    model="claude-sonnet-4-6",
    max_tokens=16000,
    thinking={"type": "enabled", "budget_tokens": 10000},
    tools=tools,
    messages=messages,
    betas=["interleaved-thinking-2025-05-14"],
)
```

**Comment 2: read the output by block type.** Loop over `response.content` and branch on `block.type`: use `block.thinking` for `thinking`, `block.name` and `block.input` for `tool_use`, and `block.text` for `text`.

**Comment 3: do not add a forced tool call to this request.** With `type: enabled`, the supported `tool_choice` values are `{"type": "auto"}`, which you get by default, and `{"type": "none"}`.

**Comment 4: consider adaptive thinking.** The header is deprecated on Claude Sonnet 4.6. Setting `thinking={"type": "adaptive"}` brings interleaving automatically, with no header to send.